**After tools finish, our orchestrator sometimes sends Claude a system message with a decision or a handoff note. Can we keep that as it is on Claude Opus 5.6?**

Make one change: add an introductory line. Anthropic's migration checklist for Claude Opus 5.6 asks for that line whenever a decision or a handoff note arrives in a system message that follows tool results. The step holds for Messages API code coming from any starting model, so a team on Claude Opus 5.5 or Claude Sonnet 5.6 needs it just as a team on Claude Opus 4.1 does. Find the places where your orchestrator sends such a system message after tool results, and give each one its introductory line before you switch.